**From scVI to scANVI: 200 epochs, then 50**

Building a reference model that can predict cell types starts with scVI and ends with scANVI. The scVI stage uses `n_latent=30` and runs up to 200 epochs on the annotated reference. Its trained model seeds scANVI through `from_scvi_model`, which takes the label column in `cell_type_key`, and scANVI then trains for no more than 50 epochs.

```python
scvi_ref = scvi.model.SCVI(adata_ref, n_latent=30)
scvi_ref.train(max_epochs=200)
scanvi_ref = scvi.model.SCANVI.from_scvi_model(scvi_ref, labels_key=cell_type_key, unlabeled_category="Unknown")
scanvi_ref.train(max_epochs=50)
```

Anthropic's bio-research plugin uses this order in `transfer_labels`, the pipeline function of its scvi-tools label transfer reference.